**I heard Claude Security, Code Review and smart reports are completely exempt from Inference hooks. True?**

Only the parts that Anthropic runs are exempt. For a Claude Enterprise organization, these model calls skip your AI security server: hosted Claude Security scans (beta) of connected repositories, Code Review (research preview) on GitHub pull requests, and the calls that build smart reports.

The related things that users do are governed, so they do get an allow or deny verdict:

- A session that a user opens to fix a Claude Security finding
- The Claude Security plugin in Claude Code
- A review run locally in Claude Code with `/code-review`
- Text or uploads that a user supplies when creating a smart report